Standing up Claude Code in Amazon Bedrock, teaching it a team's conventions, and packaging everyday workflows for reuse are the tasks that one Code with Claude session sets out to cover in 45 minutes. CLAUDE.md is what the description names for teaching the conventions, and agent skills are the reusable form the workflows take. The session is the Code with Claude session on Claude on AWS.